**Q: My plan is to generate the Video SDK JWT once and paste it into `.env` as a permanent setting. Does that match how the Zoom plugin describes it?**

It does not. The Video SDK environment variable reference in the Zoom plugin for Claude, found in Anthropic's knowledge-work-plugins repository, puts `VIDEO_SDK_TOKEN` / `VIDEO_SDK_JWT` under runtime-only values, apart from the table of standard `.env` keys. It describes them as short-lived and generated server-side. In that setup, the server uses `ZOOM_VIDEO_SDK_SECRET` for token/signature generation, and clients fetch a short-lived token from the URL stored in `VIDEO_SDK_TOKEN_ENDPOINT`. A token pasted in once as a fixed value does not fit a short-lived, runtime-only value.